# Handover note: the S3 bucket behind our Claude Platform workspace

You're taking over the Amazon S3 bucket that our Claude Platform workspace uses for Enterprise Frontier Safeguards (EFS, in beta). It's selected under **Sealed Safety Data storage**, so it receives Sealed Safety Data: prompts, responses, and model reasoning encrypted in Anthropic's format. None of us can read those objects.

**The data is temporary.** After we send a request, its Sealed Safety Data stays in the bucket for a limited number of days. The name for that window is the retention period, and 28 days is the longest it runs. Claude Models on Google Cloud (Anthropic managed) defines the period the same way.

**There is no cleanup job to inherit.** You won't find a deletion script in our repository, because with S3 on Claude Platform the customer doesn't set up any cleanup. Anthropic removes expired objects from our bucket.

**Deletion works one object at a time.** Anthropic deletes an object once everything inside it is past the retention period. If any of its contents are still within the period, that condition hasn't been met yet. Old versions and some objects stay longer, so expect to see some older items in the bucket.

**Your Cloud Storage experience won't carry over directly.** I know your last team ran EFS on a Google Cloud Storage bucket. There the trigger is the object's age: it's deleted after 28 days and permanently removed at least a day later. Our S3 bucket on Claude Platform uses a different trigger, which is that all of an object's contents have passed the retention period, with the exception for old versions and some objects noted above.